**Troubleshooting: sandbox pods still running after the `cma-sandboxes` release was removed**

**What you see.** Someone ran `helm uninstall` on the `cma-sandboxes` chart, which hosts Claude Managed Agents (beta) sessions on your own Kubernetes cluster. The chart's network policies are no longer present, yet session sandboxes are still up.

**Background.** Anthropic publishes this chart and its images for GKE, Amazon EKS and other clusters. A component called the dispatcher polls the work queue of the Managed Agents environment and hands each session a pod to itself. Several controls isolate that pod:

- It runs under gVisor.
- It sits behind the chart's network policies.
- It has a filesystem and resource limits that belong to it alone.
- It doesn't hold the environment key, which stays with the dispatcher.

**Cause.** `helm uninstall` on its own removes the network policies but doesn't remove the sessions' sandboxes. The pods continue to run with one of the controls above missing, so the chart's limits on where they can connect no longer apply.

**Prevention.** Treat removal as a sequence in which the Helm command is never the first step. The dispatcher has to be stopped and the sandboxes deleted before the chart is taken off the cluster. The exact order is given under Removal in the Kubernetes install guide, kept in the `anthropics/anthropic-cli` repository on GitHub. Check any cleanup script or teardown job for a bare `helm uninstall` aimed at this release, on every kind of cluster, and replace it with that sequence.